Vertiso Memory, a memory plugin in the Claude marketplace, exposes what its listing calls a small, composable toolset over MCP, the protocol through which a client connects to its server. Four tools are described by function. `remember` captures a durable fact. `recall` performs hybrid search with synthesized answers. `search` performs a ranked hybrid record lookup. `get_memory` inspects specific memories.